Dmitri runs infrastructure for a small game studio. To get Claude Cowork to summarize his week on call, he has been copying alert lists and chat threads out of other apps and pasting them into the prompt. It is slow, and he keeps missing things.

Connectors remove the copying. A connector lets Claude Cowork work directly with one of his systems, such as PagerDuty, Slack or GitHub, which makes Cowork more powerful than it is with pasted text alone. To set them up, Dmitri navigates to Customize → Connectors in Cowork and connects the tools he needs. He stays in charge of what Cowork can reach, because the user controls permissions and access.